Olek's local MCP server loads a large search index and needs about 50 seconds before it is ready. Claude Code gives up on it at launch. He raised a timeout he found in a colleague's shell profile, but nothing changed.

He had changed the wrong one of two similarly named Claude Code environment variables, both measured in milliseconds. `MCP_TIMEOUT` governs MCP server startup and defaults to 30000, or 30 seconds. `MCP_TOOL_TIMEOUT` governs MCP tool execution and defaults to 100000000, about 28 hours. A slow start calls for the first:

```bash
export MCP_TIMEOUT="90000"
claude
```

This gives the server 90 seconds to start. `MCP_TOOL_TIMEOUT` matters later, when a tool is running. For HTTP, SSE, and claude.ai connector servers, each request also times out after 60 seconds by default. Stdio and WebSocket servers have no such per-request timer.